No single IAM role carries all of Anthropic's access to a bucket used for Enterprise Frontier Safeguards (beta) customer-owned storage on Amazon S3. Access is divided among seven roles, with one kind of work allowed per role. You can tell them apart by the last part of the name, which is `ingest`, `read`, `maintenance`, `media-erasure`, `verify`, `transcripts`, or `review`. Before that ending come the text `anthropic-efs-` and a setup-specific value of 20 characters called `RoleDigest`, so the full form is `anthropic-efs-<RoleDigest>-<ending>`.